MVB Bank used Claude to shorten a workflow in its loan operations. Anthropic's case study on the bank reports that the task went from 6 hours to 30 minutes, with a 99% accuracy rate. The 30-minute figure includes human review, because a person at MVB Bank still checks the result of the automated work.